Keiko volunteers at a tool-lending library. Her checkout app works, but it forgets every loan when it restarts because it has nowhere lasting to store records. She has never installed a database or wired one to an app.

With Ample Computer, a hosting plugin in the Claude marketplace, Claude can do both parts. The listing says Claude can create Postgres, MySQL, Redis or MongoDB databases and connect them to the user's app for them. Keiko would ask for one of those four, and Claude would handle the creation and the connection.

The plugin lists four database tools:

- `ample_database_create`
- `ample_database_delete`
- `ample_database_get`
- `ample_database_list`

Of these, `ample_database_create` is the one whose name matches Keiko's first step of making a new database for her loan records.